**`sshHostAllowlist` set in two places**

`sshHostAllowlist` restricts Claude Desktop SSH sessions to hosts whose resolved hostname matches one of its patterns. If it is set in both server-managed settings and on the computer, Claude Desktop v3.1623.0 or later requires a host to match each list, so allowing a host means adding it to every list. Exceptions exist: users aren't held to both lists before Desktop fetches server-managed settings after a launch, when they sign in to another organization or a personal account, or when `managedSourcesBehavior` is `"merge"` in the highest-ranked source. Set the same list in both places for that reason.